# Support thread: "Our tool registry never serializes the same way twice"

**Question.** Our agent runs on Claude Fable 5.2 through the Claude API. We build `tools` from a registry whose iteration order varies, JSON keys come out shuffled, and a `cache_control` marker moves around. Some tools use `defer_loading`. Now `prefix_diff.py`, the Python script that compares consecutive captured requests, reports `MISMATCH`. Must every request be byte-identical to keep preserved thinking?

**Answer.** No. Preserved thinking ties each `thinking` block to the system prompt, tools and messages before it, but the comparison has exceptions. Tools are matched as a set keyed by name, so array order is irrelevant. Key order and `cache_control` markers are ignored too, and so is a tool field left at its default.

Look at the attribution line printed with the `MISMATCH`. It names the site and the first changed character:

```text
tools: lookup_order description changed at char 23: "...order by id." -> "...order by id. Today is 2026-09-02."
```

This is the real edit: the description of `lookup_order` gained a date. Stop rendering dynamic text into tool descriptions.

**Follow-up.** One of our deferred tools changed too, and nothing was flagged. Why?

**Answer.** A `defer_loading` tool is not compared until something names it. Once a tool result, a tool-search result or a `tool_addition` has named it, the exemption is over and its definition is compared like any other, so keep it stable from then on.

**Follow-up.** Can we quote the verdict's `pattern` as the cause?

**Answer.** Only tentatively. A verdict has this shape, shown here for a system prompt edit:

```text
kind=system_changed; pattern=system_rerendered; sections=system; changed_validated=system.0
```

The script borrows the API's words to guess the `pattern`. When the API's own header says something else, report what the header says.